A wealth manager is getting ready for a third-quarter review with a retired couple and wants last year's tax picture in front of her, even though the meeting covers only three months. The `/pre-meeting` skill in Anthropic's Claude for Financial Advisors plugin supplies it. The skill tells Claude to pull a look-back report from the connected estate platform (for example Wealth.com) for the most recent filed tax year, whatever timeframe the review covers. A quarterly, annual or ad hoc review all get the same year.

The report covers the tax year, filing status, AGI, taxable income, federal and state tax, capital gains, dividends and deductions, plus the federal and state bracket tables. Claude takes these items as the estate platform reports them.